Capping each run of a recurring agent job at $5 takes one setting in the Claude Managed Agents beta. The amount is written in cents as a string, which makes $5 `"500"`, and the currency must be `USD`. At fire time every session that the scheduled deployment creates receives its own copy of the cap and acts just as a directly budgeted session would. The setting is the deployment's `budget`, identical in shape to a session budget, shown here as a Python argument to `client.beta.deployments.create`:

```python
budget={
    "type": "limit",
    "max_list_cost": {"amount": "500", "currency": "USD"},
}
```